Windows developers who want the Claude Platform `ant` CLI can install it within Windows Subsystem for Linux (WSL). After signing in with the CLI there, they should also execute their code there, which lets the code find the sign-in. The installer is the one-line curl command that also serves macOS and Linux:

```bash
curl -fsSL https://platform.claude.com/install/ant.sh | sh
```